Which credential a self-hosted worker presents depends on how you use Claude Managed Agents, a beta feature. Going through a cloud platform means the worker proves its identity with credentials belonging to that platform. A developer who sets up a worker on Claude Models on Google Cloud (Anthropic managed), for instance, relies on Google Cloud credentials and the worker's IAM role. What these credentials replace is the environment service key, `ANTHROPIC_ENVIRONMENT_KEY`, the key that authorizes polling the work queue and submitting results.